**Q: A folder move in our Compliance API feed shows `member_gained_count` of 0 and `member_lost_count` of 0. So nobody's access changed, correct?**

That doesn't follow. In a `claude_artifact_folder_moved` activity (`GET /v1/compliance/activities`), these counts look only at individual sharing on folders that contain the moved folder, directly or through other folders. `member_gained_count` is the number of people with whom such a folder was individually shared after the move and none was before. `member_lost_count` is the reverse: shared before, none after.

Access that comes only through a group or organization-wide sharing is left out, so zero doesn't mean nobody gained or lost access. Counted people can also have access another way, such as through the moved folder's own sharing. Each field is absent when it could not be determined.